**The `marketplaces/<name>/` directory**

`marketplaces/<name>/` holds Claude Code's clone or download of a plugin marketplace that you added from GitHub, another Git host, or a URL. The path is relative to the plugins root, `~/.claude/plugins` unless `CLAUDE_CODE_PLUGIN_CACHE_DIR` is set. Marketplaces added from a local `file` or `directory` source aren't copied there. For those, `known_marketplaces.json`, the record of marketplaces Claude Code has fetched, lists the path you gave as the `installLocation`.